# Troubleshooting: an MCP server is missing from Claude's directory or won't transfer files

These entries are for developers who want their MCP server listed as a directory connector, which is a server in Anthropic's connector directory after review.

## The server is in the MCP Registry, but Claude users can't find it

**Cause:** The open MCP Registry (`registry.modelcontextprotocol.io`) and the Anthropic Directory are independent of each other. A registry entry doesn't make the server show up in Claude.

**Fix:** Submit the server through Anthropic's directory submission form. Browse, search and Suggested Connectors inside Claude cover directory connectors only.

## The server was added to `modelcontextprotocol/servers` on GitHub, and nothing changed in Claude

**Cause:** That repository is also separate from the Anthropic Directory, so publishing there has no effect on what Claude surfaces.

**Fix:** Use the same directory submission form. A connector that isn't in the directory can be distributed as a custom connector, which a user or an organization Owner adds by URL, but a custom connector has no in-product discovery.

## A listing for per-tenant URLs can't be published

**Cause:** When the server URL differs for each tenant, as in `{tenant}.mcp.example.com`, the developer submits one directory listing with a URL pattern, and each user types their own URL at connection time. Publication of that kind of listing is possible only once it has the **Verified** label.

**Fix:** The listing needs the **Verified** label first.

## Files don't transfer for a per-tenant listing

**Cause:** Claude doesn't transfer files for any directory listing that uses a URL pattern. The behavior comes from the listing type.

**Fix:** Plan the per-tenant connector without file transfers. Moving tenants to a custom connector doesn't restore them, because file transfers aren't available for custom connectors either.